**What `claim()` can't change**

`claim()` binds a spare Claude Code process to a session in the TypeScript Agent SDK, but it can't alter every option. Options such as `mcpServers`, `hooks`, `canUseTool`, `settingSources`, and `plugins` keep the values given to `prewarm()`, the alpha function (v0.3.282 or later) that started the spare. If sessions need different values for these options, keep a separate spare for each set of values.